A tabletop role-playing companion keeps sessions going for hours, and resending the whole campaign to the Claude API gets expensive. Its developer copies a cookbook recipe that deletes older turns in application code before each request, assuming that a published recipe must be safe.

That assumption needs checking. Anthropic's Preserved thinking page governs which conversation-history edits are valid on the Claude API. The client-side prune recipes in the cost guide and the cookbook, which trim history in the developer's own code, do not account for it.

Before shipping, the developer should read the Preserved thinking page and compare each edit that the recipe makes against what the page allows. Where they conflict, the page decides. Any pruning that passes can then be tested like other cost changes: alone, against the project's eval, kept or reverted.